**Q: For keyboard shortcuts in Claude's computer toolset, I think modifiers are joined with a plus sign and capitalization doesn't matter. Do I have that right?**

You do. In the `key` action of the computer toolset in the Claude beta Messages API, "+" combines modifiers with a key, as in "ctrl+s", "alt+Tab" or "ctrl+shift+Escape". Key names are case-insensitive, so "escape" and "Escape" name the same key. Supported common names include "Return", "Tab", "Escape", "Up", "Down", "Left", "Right", "Home", "End", "Page_Up", "Page_Down", "Delete" and "BackSpace". The page keys are spelled with an underscore. The key or combination goes in the `text` field of `BetaComputerKeyInput`:

```json
{"text": "ctrl+shift+Escape"}
```